An accounting firm's sysadmin copies a colleague's script that inventories API keys and workspaces, then swaps in the key for the firm's Claude Enterprise (claude.ai) organization. The script was written for another kind of account and does not apply.

Although the Admin API is one set of endpoints under `https://api.anthropic.com/v1/organizations/`, each organization type reaches only a subset. The endpoints for workspaces, API keys and rate limits are available to Claude Console (Claude Platform) organizations and not to Claude Enterprise ones.

If the firm also has a Claude Console organization, the script belongs there, with the Admin API key for that type. For the Enterprise organization, an inventory can be built from resources that it does have, such as members, invites, groups, custom roles and spend limits, using an Enterprise Admin API key.